**Q: I just joined a team that builds a Zoom App, and nobody wrote down the routine. What does a typical local session look like from start to finish?**

The Debugging Guide in the Zoom plugin for Claude (`zoom-apps-sdk` skill, Anthropic's knowledge-work-plugins repository) describes a common workflow with two terminals. One runs your server, and the other runs ngrok, the HTTPS tunnel to it:

```bash
# Terminal 1: Start server
npm run dev

# Terminal 2: Start ngrok
ngrok http 3000
```

With both running, follow these steps:

1. Copy the ngrok URL.
2. Update the URLs in Zoom Marketplace if the ngrok URL changed.
3. Open the Zoom client.
4. Click your app in the sidebar or during a meeting.
5. Check ngrok's local request inspector for request logs.